The administrator of a large Slack workspace keeps seeing Claude answer questions with material from stale project channels and social chatter. She wants its searches confined to the channels where a team has deliberately brought Claude in. Asking people to name channels in every message hasn't worked.

Claude Tag, which brings Claude into Slack, has an admin setting for this. The Claude Code 2.1.283 release (September 25, 2026) added "Channels Claude can search", which limits Claude's Slack search to public channels it has been added to. The setting can be applied per organization, per workspace or per channel.

She turns it on for the engineering workspace first. A team that wants its public channel included in Claude's searches then adds Claude to that channel.